After a user reviews the outputs of a skill's test cases, Claude has to decide where revision effort goes. It goes to the cases that drew a specific complaint, such as "the chart is missing axis labels". A run whose comment was left blank counts as acceptable to the user:

```json
{"run_id": "eval-1-with_skill", "feedback": "", "timestamp": "..."}
```

This reading of empty strings in `feedback.json` is an instruction in skill-creator, the skill for building and improving skills in Anthropic's claude-plugins-official GitHub repository.